To keep a Claude Code self-hosted environment's secret out of shell history and unreadable to other users of the host, write it to disk by pasting it into `cat` inside a subshell with a restrictive `umask`. Make the directory first with `mkdir -p /etc/claude`, a location that requires root. Then run:

```bash
(umask 077 && cat > /etc/claude/environment-secret)
```

The terminal waits for input: paste the copied value, hit Enter, and finish with Ctrl-D. Only the user who ran the command can read the resulting secret file, which the self-hosted runner loads through `--environment-secret-file`. This feature is in public beta for Team and Enterprise plans.